A backend contractor has got as far as Zoom sending users back to his Node service with a value in hand. He now has to turn that value into credentials that can call the chat API, and he needs the exact shape of the request.

The value is the authorization `code`, and the step is the token exchange. The Zoom plugin's Team Chat OAuth setup example (anthropics/knowledge-work-plugins repository) places it on the server side and shows it as Node-style pseudo-code:

```js
// POST https://zoom.us/oauth/token
// grant_type=authorization_code&code=...&redirect_uri=...
// Authorization: Basic base64(client_id:client_secret)
```

The request is a POST with three parameters: `grant_type=authorization_code`, `code` and `redirect_uri`. The `Authorization` header uses Basic authentication, with `client_id:client_secret` encoded in base64. The exchange yields an `access_token` and a `refresh_token`. The redirect URL sent here has to match the Zoom Marketplace configuration, because a mismatch causes `Invalid redirect`.